**`claude-gateway-task` role**

`claude-gateway-task` is the dedicated IAM task role under which Claude apps gateway runs on Amazon ECS in the AWS example deployment. Its trust policy lets `ecs-tasks.amazonaws.com` assume it, and it can do one thing: invoke Claude models on Amazon Bedrock. The allowed actions are `bedrock:InvokeModel`, `bedrock:InvokeModelWithResponseStream`, and `bedrock:CountTokens`.

```bash
cat > ecs-trust.json <<'EOF'
{
  "Version": "2012-10-17",
  "Statement": [{
    "Effect": "Allow",
    "Principal": { "Service": "ecs-tasks.amazonaws.com" },
    "Action": "sts:AssumeRole"
  }]
}
EOF

aws iam create-role --role-name claude-gateway-task \
  --assume-role-policy-document file://ecs-trust.json
```

These permissions are for a Bedrock upstream; a Claude Platform on AWS upstream needs different IAM permissions.